**Which value goes in the URL**

Hana is building an internal admin page with a "check connection" button next to each place her organization sends telemetry. Her first draft put the team's nickname for the destination into the request URL, and she is unsure what belongs there.

The button should call the Claude API's Test a Telemetry Destination endpoint, which is in beta. It takes exactly one path parameter, `destination_id`, a string holding the ID of the destination to test. These IDs start with `tdst_`, which gives Hana a simple way to spot a wrong value before sending.

```
POST /v1/organizations/telemetry_destinations/{destination_id}/test
```

Her page stores each destination's `tdst_` ID and substitutes it into the path. She also disables the button for 10 seconds after a click, because a quicker repeat test of the same destination may be answered with status 429.